**Q: With "Robotics" in the name, I assume Gambit Robotics is focused right now on robot arms that cook the whole meal for you. Correct?**

No, full automation is the long-term vision and not the near-term focus. Anthropic's case study says Gambit's co-founders believe the future of the home is specialized, distributed robotics, including robotic arms capable of end-to-end cooking. In the near term, they see a massive opportunity in augmentation and assistance, and their Claude-powered device coaches a human cook. Co-founder Nicole Maffeo explained the reasoning: "People primarily want assistance to make cooking easier, quicker, and to get better results, not end-to-end automation." For Gambit, success means better food in less time.